A maintenance engineer at a bottling plant wants technicians to type a question and get an answer drawn from the plant's own equipment manuals. He has never built such a thing, and he also wants a way to measure whether the answers are right.

The Claude Cookbooks guide "Retrieval Augmented Generation with Claude", in the `capabilities` directory of anthropics/claude-cookbooks, covers this. Retrieval-augmented generation (RAG) enhances Claude's capabilities with domain-specific knowledge, which in his case means the manuals. The guide demonstrates three things: building a RAG system from scratch, optimizing its performance, and creating an evaluation suite.

For the optimization step, the Capabilities README names summary indexing and re-ranking as examples of techniques. According to that README, the guide teaches how such techniques can significantly improve precision, recall, and overall accuracy in question-answering tasks.